`release_notes` can act as a label for each build that goes through the Claude Platform Plugins API, provided that every build gets its own value. After a failed or unanswered upload, you compare a version's value with what you sent and recognize your work. The field gives no help when it is `null`. In that case, or whenever you cannot tell for some other reason, treat the plugin or version as not yours.